Sealed Safety Data serves automated safety monitoring in Enterprise Frontier Safeguards (EFS), which is in beta. It consists of prompts, responses, and model reasoning, and Anthropic encrypts it in its own format. As a result, your team can't read it, and that stays true when the data lives in a bucket inside your own cloud account.